Kwame, a QA analyst, has been told that the bad routing prompt was reverted. Before he closes the incident he wants evidence that the broken category works as well as it did originally.

With Managed Agents he can rerun just the affected tickets against the older agent version. The Claude Cookbook prompt versioning tutorial (April 7, 2026) confirmed its rollback that way in Python. Its helper `triage(version, ticket)` opens a session pinned to one version through `client.beta.sessions.create` and returns the agent's JSON verdict; `tickets` is the labelled test set.

```python
billing = [t for t in tickets if t["team"] == "billing"]
rerun = [triage(version=1, ticket=t).get("team") for t in billing]
print(f"billing tickets via version=1: {rerun.count('billing')}/{len(billing)} correct")
```

In that tutorial, whose model setting defaults to `claude-sonnet-5-5`, the rerun printed 4/5 correct. That matched version 1's original billing score, after version 2 had scored 2/5.